Hashes refuse to match for a developer at a public-library catalog vendor. Her verifier takes an Access Transparency event from the Activity Feed, serializes every field including the log position number, and compares the result with the log's proof.

Including that number is a mistake. In the transparency log (beta), a leaf is the entry an event becomes: one schema-version byte followed by RFC 8785 canonical JSON of that version's fixed set of fields. `transparency_log_leaf_index` is assigned when the event is appended to the log, and it is not among the fields that make up the leaf.

She leaves it out when rebuilding the leaf, along with other served fields outside the version's set, such as `workspace_uuid`. The index is still what she passes as `leaf_index` to `GET /v1/compliance/transparency_log/inclusion` to request the proof.